**Q: Two complaints landed this week about Claude Opus 5. Chat users say replies run long, and the ops team says the agent logs are noisy. Same cause?**

They are two tendencies of Claude Opus 5, and each often needs its own prompt tuning. The first shows up in conversation: default user-facing responses are longer than those of prior Opus models. The second shows up in agentic sessions, where the model works through a task with tools. There it narrates readily, tends to announce what it is about to do, and often produces more output per message than prior models did.

For the chat product, add an explicit instruction to be concise. For the agent, describe the cadence and shape of the progress updates you want, such as one sentence before the first tool call.